Gareth, who manages software rollouts at a Claude Enterprise construction firm, has just uploaded an estimating bundle. He wants to check whether staff get it automatically or merely have the option, and whether that choice was made for this bundle or came from a default.

The Plugin object in the Claude Plugins API carries both answers. `organization_installation_preference` is `required`, `auto_install`, `available`, or `not_available`; a value the API does not yet name is returned as stored. It is the organization-wide setting every member gets unless an RBAC Group they belong to holds its own. `organization_installation_preference_inherited` is true while the Plugin has no organization-wide setting of its own and uses its plugin marketplace's default. Both fields are null for member-owned Plugins, which have shares instead. The Plugins API covers Claude Enterprise organizations only, not Claude Console organizations or those with HIPAA readiness enabled.